The Supersql plugin for Claude, according to its marketplace listing, handles four kinds of work on SQL text: checking it, fixing it, converting it and explaining it. These apply to Postgres, MySQL and SQLite. The listing adds that a person can put questions to a CSV, Excel, Parquet or SQLite file, and says these features are free and need no account.